**`content` of running and late results**

The `content` field of a running result (a `tool_result` with `"status": "running"`) or a late result (one sent after a call's first result) obeys the rules for any `tool_result` block on the Claude API, with one exception. Neither kind may hold `tool_reference` blocks. A tool that returns such blocks has to finish first, and the application then sends them in one final result that is also the call's first result.